Any volunteer at a food bank can add lines to the stored memory behind its scheduling assistant, which runs on the Claude API. The developer plans to load that memory into the `system` field for new chats, and the coordinators who use the assistant would not expect it to obey whatever a volunteer wrote.

Text like this has one safe location: a `tool_result` block. The rule covers stored memory and instruction files that others can change, such as `AGENTS.md` or `CLAUDE.md`, whenever the user wouldn't expect Claude to trust them. It applies from the very first version, not only to updates.

Three places are ruled out. A system message is one, because Claude follows it as the developer's own instruction. The text of a user message is another. The third, for new conversations, is the top-level `system` field. Removing such text from a conversation already running is an edit and needs separate handling.